**Q: Some entries in my Claude message batch failed. How do I log what type of error each one hit? Rust SDK.**

A failed request in the Message Batches API shows up as `MessageBatchResult::Errored(result)`, with the failure in `result.error`. Convert a reference to that value into an `anthropic::ErrorEvent`, then call `.kind()` on the event:

```rust
let mut results = batches.results(&batch.id).await?;
while let Some(line) = results.try_next().await? {
    let id = line.custom_id;
    if let MessageBatchResult::Errored(result) = line.result {
        eprintln!("[{id}] {:?}", anthropic::ErrorEvent::from(&result.error).kind());
    }
}
```

The `batches` variable is the handle from `client.messages().batches()` in the Claude API Rust SDK. Printing the `custom_id`, your own label for the request, next to the error kind shows which input failed.